Each SDK's self-hosted worker for Claude Managed Agents (beta) has its own backstop, the fallback that converts a hung call to a wrapped MCP server into an error tool result when the MCP client has no timeout.

| SDK | Backstop | Fires after |
| --- | --- | --- |
| Python | The worker's tool call limit | 325 seconds |
| TypeScript | The MCP SDK's default request timeout | About a minute |
| Go | The worker's tool call limit | 325 seconds |

TypeScript is the exception among the three, in both mechanism and duration.